Some tasks call for more than a prompt can carry: written directions, scripts to run, and supporting resources that belong together. Claude Platform lets that material be arranged in an organized folder that adds to what Claude can do, and the feature is named Agent Skills. If a ready-made Skill covers the task, a developer uses it through the Claude API. If none does, the same API supports creating a custom Skill, managing it, and putting it to use.